**How a PHP application moves to a newer Claude API version**

A team that wants its PHP code on a newer Claude API version gets there by upgrading the Anthropic PHP SDK (`anthropic-ai/sdk`) to a new major release. The reason is how the SDK selects the version. Each Claude API request uses some API version, and the SDK uses the one that was current at the release of its own major version. The installed major version is thus what determines the API version.